Code that adds the same beta header to every Claude Managed Agents request will break on memory store calls. Memory stores, which hold text documents that persist between sessions, are in public beta under a header of their own, and a request to them that carries both headers returns status 400. The header to leave off is `managed-agents-2026-04-01`. The one that belongs is `agent-memory-2026-07-22`, and the SDK already supplies it on every method under `client.beta.memory_stores`.